**Only our billing-summary worker should reach the Claude API through SPIFFE. How do I restrict the federation rule to exactly that one?**

Put the worker's full SPIFFE ID in `subject_prefix` and leave off the trailing `*`. In Anthropic's Workload Identity Federation, the rule's `match` block decides which JWT-SVIDs (signed SPIFFE identity tokens) are accepted, and it should be as narrow as your use case permits:

```json
"match": {
  "subject_prefix": "spiffe://prod.example.com/ns/billing/sa/summary-worker",
  "audience": "https://api.anthropic.com"
}
```

Avoid the broad form `spiffe://prod.example.com/*`. That value matches every workload in the trust domain, so any of them would satisfy the rule's subject check. Keep the `audience` matcher as well, since a rule without one accepts tokens issued for any audience.